**Q: I remember putting Grep and Glob in Claude Code's `--tools` option on a native build and nothing happening. Were those names really being ignored?**

Your memory is right. Before Claude Code 2.1.162, on native builds with embedded search, the names Grep and Glob were silently ignored when passed to `--tools`. Version 2.1.162 changed that behavior: explicitly listing Grep or Glob in `--tools` now provides the dedicated search tools on those builds. The change is described specifically for native builds that have embedded search, and it depends on naming the tools explicitly in the option. If you tried this on an earlier version and gave up, it works from 2.1.162.